Friday afternoon, a food-truck inventory assistant's developer stops a reminder from being stripped out of old turns, replays the saved chats against Claude Sonnet 5.5, and sees identical breaks. Her finger is over the revert button.

That result is expected under preserved thinking on the Claude API, which invalidates `thinking` blocks that follow any edit to already-sent content. The replay probe counts dropped blocks, and that count cannot move while any edit remains on the first-break pair, the two requests where the conversation first breaks. If her system prompt still changes between those requests, the same breaks come back even though the reminder fix is correct.

She should read the pair diff instead of reverting. She runs `prefix_diff.py` on the pair and checks whether the reminder's line, such as `messages[2] (user) content[1] (text) removed`, is gone. If it is, the fix worked.